**I learn best from working code. What does a complete resource function look like when the data sits behind another system's API?**

This resource (data an MCP server offers for people to attach to messages) is written with version 2 of the MCP Python SDK:

```python
@mcp.resource("agenda://spring-workshop", mime_type="text/markdown")
async def spring_workshop_agenda() -> str:
    """Start and end time of each talk at the spring workshop."""
    response = await api.get("/events/spring-workshop/agenda")
    response.raise_for_status()  # stop if the booking system returns an error
    return response.text
```

The decorator supplies the address and MIME type, and the docstring describes the data. In the body, `api.get()` asks the booking system for the agenda, `raise_for_status()` stops on an error, and the text is returned. Unless such a function checks who's asking, everyone who can connect to the server must be allowed to see its data.